**Rules for the scopes field, all in one place?**

*Short version, please: Requested scopes, Tunnel OAuth configuration, Claude Enterprise MCP tunnel.*

**Requested scopes** lists what Claude asks for at sign-in. Separate the scopes with spaces:

```text
openid docs:read docs:write offline_access
```

If `offline_access` appears in the authorization server's metadata, add it so that members stay connected.

Dynamic client registration adds a limit: every scope you enter has to be one that Claude registers. Claude takes those from the MCP server's `401` response. When the `401` names no scopes, it falls back to `scopes_supported` in the MCP server's protected-resource document, `/.well-known/oauth-protected-resource`. If a scope you need falls outside that set, use your own OAuth client instead.